# The RBAC Role object in the Claude API

An RBAC (role-based access control) Role is an object that the Claude API exposes to Claude Enterprise organizations. The RBAC Roles API is limited to that kind of organization. An Enterprise organization can see its roles through the List RBAC Roles endpoint, `GET /v1/organizations/rbac_roles`.

A successful response is a JSON object with three top-level fields. The first, `data`, is an array of RBACRole objects and holds the roles themselves. The second, `has_more`, is a boolean, and the third, `next_page`, is either a string or null. Those last two describe the paging of the list and say nothing about any individual role.

Every entry in `data` has six fields:

| Field | Contents |
|---|---|
| `type` | The object type, which is always `"rbac_role"` |
| `id` | The role's ID |
| `display_name` | The role's name |
| `source` | Whether the role is built-in or custom |
| `created_at` | When the role was created, as an RFC 3339 datetime string |
| `updated_at` | When the role was last updated, in the same format |

A single role looks like this:

```json
{
  "id": "rbac_role_016J8xVtKpDq3Wy9ZmN2hR4s",
  "created_at": "2024-10-30T23:58:27.427722Z",
  "display_name": "Project Editor",
  "source": {
    "type": "built_in"
  },
  "type": "rbac_role",
  "updated_at": "2024-10-30T23:58:27.427722Z"
}
```

The word `type` occurs twice here with two meanings. At the top level of the role it identifies the object as an `rbac_role`, and it never varies. Inside `source` it gives the role's origin, which for this "Project Editor" role is `built_in`. Note also that `source` is an object and not a bare string, so the origin is read from `source.type`.